Mei, a technical writer, wants to stop Claude Code from publishing her session output as web pages, and she would rather not edit JSON. Her coworker Sam went looking for the same switch and couldn't find it at all.

For Mei, the answer is `/config`. Turning off the **Artifacts** row there disables the Artifact tool, which publishes session output as a private web page on claude.ai. Claude Code writes the `enableArtifact` key to her user settings, `~/.claude/settings.json`, so people don't usually edit it by hand.

Sam's missing row has a reason. While a source other than his own user settings keeps the tool off, such as another settings file with `"enableArtifact": false`, Claude Code hides the **Artifacts** row. Turning it on there wouldn't change anything, because no settings file can turn the tool back on.